**Our setup script for Claude OpenTelemetry export always sends `telemetry-destinations-2026-08-11`, because the runbook calls the feature a beta. Is the runbook out of date?**

Yes, it describes the situation before December 16, 2026. On that date, OpenTelemetry export on Claude Platform left beta, and the telemetry destinations API stopped requiring the `telemetry-destinations-2026-08-11` beta header. A telemetry destination is the OpenTelemetry endpoint to which the Claude API exports spans for your requests.

Update the runbook in two places: remove the beta label from OpenTelemetry export, and stop listing the header as a requirement for telemetry destinations calls. Anthropic published guidance on migrating from the beta along with the change, so read it before you edit the script.